A network administrator is configuring a gateway in front of several MCP servers and asks whether her gateway or the servers are responsible for turning away requests with broken or absent headers.

SEP-2243 (created 2026-02-04, Final), which mirrors JSON-RPC fields into HTTP headers for the Model Context Protocol's Streamable HTTP transport, divides the duty. The cases are malformed Base64 values (bad padding like `=?base64?SGVsbG8?=` or bad characters like `=?base64?SGVs!!!bG8=?=`) and headers such as `Mcp-Name` or `Mcp-Param-Region` that are missing although the body holds the value. The server MUST reject these with HTTP 400 plus the `HeaderMismatch` error code, which is `-32001` in the SEP and `-32020` in the current MCP specification. Intermediaries such as her gateway MAY reject them with a 400 status code. She can add the check or skip it; the servers must enforce it either way.